**A mentoring conversation about a suspiciously clean result**

Priya had replayed captured chat conversations against Claude Sonnet 5.5 to see whether her harness broke preserved thinking, the check that invalidates a `thinking` block once earlier history changes. She found no breaks and wanted to close the ticket.

**Tom:** Did you ever see the API report a break in this setup?

**Priya:** No, and I took that as good news.

**Tom:** It could also mean the check never ran. One conversation gets broken deliberately before any count is believed. The `--self-test` option of the Python probe `drop_block_probe.py` does that by editing the first user message in front of a minted thinking block.

She got approval for the three billed requests and ran it. The output said `NOT WIRED`.

**Priya:** What leads to that?

**Tom:** The model id may be wrong. The platform may not offer the controls. The beta header may be absent, or the field may be misspelled. A gateway or proxy may also be discarding the `anthropic-beta` header or the `block_binding` field. Your zero tells us nothing until this is fixed.

**Priya:** Is there useful work in the meantime?

**Tom:** Diff consecutive request bodies and read the code that builds `system`, `tools` and `messages`. Those two tell you where to look before paying for replays.

**Priya:** Are they enough on their own?

**Tom:** They rank below the API's diagnosis as evidence, with the diff ahead of the code. Once the API names the shape of an edit, the diff and the code lead you to the line responsible.